Threads of a dynamic workflow run in Claude Managed Agents (beta) never stay active past their run, and some close well before it ends, once they have returned a result or the run is finished with them. If one is mid-work or waiting on the client at that moment, the server stops it before archiving it, which voids whatever call from it was still pending on the client. The archived thread then shows the status `terminated`.